Priya, a freelance developer, has agreed to build a custom video layout for a client's Zoom meetings. She has the Zoom plugin for Claude and wants to know which of its parts apply to this job.

The plugin, found in Anthropic's `knowledge-work-plugins` repository, organizes its material as skills, and its Immersive Experiences guide names the ones she needs. The primary skill is `zoom-apps-sdk`, which covers the Layers API, the interface that lets an app take over a meeting's video display. The second is `oauth`, for authentication.

The guide's skill chain links `zoom-apps-sdk` to `oauth` for authorization. It also links to a third skill, `zoom-rest-api`, for meeting management, and marks that one as optional. Priya therefore needs the first two and can add `zoom-rest-api` if the client's project calls for managing meetings.